The titling-compare subagent receives two inputs from the estate-and-tax-brief skill in Claude for Financial Advisors. The "intended" side is the estate plan structure from Step 2. The "actual" side is the Step 4 account data plus every balance-sheet value that stands in for the custodian, each passed as the system returned it and named with that system. No part of the estate platform's balance sheet goes on the intended side, because it shows what is on file rather than what the plan intends.